**Q: I know I can click and type in a Claude doc. How do I fix wording by hand in an animation or a dashboard that Claude built?**

Those two kinds of Claude artifact each have their own steps.

In an animation, open **Tweaks** and retype the on-screen text. It saves as you go.

In a dashboard, turn on editing, retype the title or caption, and then save. To change a dashboard's charts and numbers, ask Claude in the conversation or leave a comment with **Send to Claude** checked.

Availability varies by plan: Claude Data for dashboards is on paid plans (Pro, Max, Ultra, Team, Enterprise), and Claude Motion is in beta on Team and Enterprise.